Withholding Claude Console access from developers is the advice that the Claude Code HIPAA settings example README gives to organizations deploying its files. The reason is a limit in the organization check applied at sign-in: it examines claude.ai sign-ins and does not cover signing in through Claude Console. The setting that performs this check, and that holds the organization ID in `settings-hipaa.json`, is `forceLoginOrgUUID`.